The Asana Work Graph is what everything in Asana runs on, according to Asana's Claude Marketplace listing. Asana is an agentic work management platform for teams of people and AI agents. The listing draws one consequence from this design: agents start with a team's goals, projects, and history when they take on work.